A developer at a recruiting software company is testing four Claude models on the same résumé-summarizing prompts through the Claude API. She changes only the model name between runs and assumes that every other setting is equal.

One setting is not: the effort parameter, which steers how much a model thinks. Left unset, it defaults to `high` on Claude Fable 5.2 and to `medium` on Claude Opus 5.6, Claude Sonnet 5.6, and Claude Haiku 5.5. Her Claude Fable 5.2 runs therefore used a higher level than the others. Setting effort explicitly to the same value removes that difference.

Her notes should also record the thinking mode. All four use adaptive thinking, where the model decides how much to think. It is always on for Claude Fable 5.2, Claude Opus 5.6, and Claude Sonnet 5.6, while Claude Haiku 5.5 is listed as adaptive without the "always on" label.